**`allowed_domains` and `blocked_domains`: Managed Agents versus the Messages API**

`allowed_domains` and `blocked_domains` restrict the hosts that `web_search` and `web_fetch` reach. Claude Managed Agents (beta) uses the same two fields as domain filtering on the Messages API server tools. Among the differences are two limits on the Managed Agents side. Each list holds at most 64 domains. A domain listed for `web_fetch` must not include a path, so write `example.com` rather than `example.com/*`.